An outdated `deepgram-sdk` installation and the credit balance of the Deepgram account are the first two things for an existing Deepgram user to look at when audio transcription throws an error in a Claude Cookbook example. Updating the Python SDK addresses one, and checking the credits that remain addresses the other. This advice comes from the April 10, 2024 notebook "Transcribe an audio file with Deepgram & use Anthropic to prepare interview questions!", which lists them as the most common fixes for its Step 3 transcription cell.